After a planning meeting, Daniel, who leads volunteers for a community festival, has a page of notes: new jobs to set up, a date to move, owners to name and hours to record. He asks whether an AI assistant can only read the festival's plan or can also make these changes.

The festival plan lives in Zoho Projects. According to its Claude marketplace listing, the Zoho Projects MCP connector, which gives AI assistants tools for that service, goes beyond retrieving data. It can also create, update, assign and manage projects, tasks, milestones and time entries.

One condition applies: these actions are available "With the required permissions". If Daniel has them, his notes fall within what the connector supports, namely creating the new tasks, updating the milestone, assigning owners and adding time entries.